**I'm just starting with Claude Code mods and keep seeing the word "turn." What counts as one, and how does my mod know when it begins?**

A turn is everything Claude does in answer to one prompt. Three events let a mod follow it: `turn.start`, `turn.step`, and `turn.complete`. The first, `turn.start`, fires when the turn begins, and a hook on it can only observe. Its `e.turnId` identifies the same turn in the other two events, so you can match them up.

```javascript
on('turn.start', async ($, e, next) => {
  $.ui.log('Turn started: ' + e.turnId)
  return next(e)
})
```

A subagent's turn also fires `turn.start`, with `e.agentId` set. That part requires Claude Code v2.1.299 or later.